Players in an amateur soccer league send questions to a referee-help bot all season, and every answer depends on one document, the league handbook. The bot's code loads that handbook from disk and packs it into each request to Claude.

A file that several calls need is the case for the Files API, a part of the Claude API for uploading and managing files to use across multiple API calls. The league's developer uploads the handbook with one endpoint and sees the uploaded files with the other:

```http
POST https://api.anthropic.com/v1/files
GET  https://api.anthropic.com/v1/files
```

After the upload, the handbook can be used across the bot's later API calls. On the first-party Claude API, a request to the Files API can be at most 500 MB.